**Unified Claude experience: one shared conversation**

The unified Claude experience puts chat and Claude Cowork into a single conversation. A user opens Claude and begins a task without first deciding whether it belongs in chat or in Cowork. The experience is offered on Pro, Max, and Ultra plans on web, desktop, and mobile, and on Team and Enterprise plans where **Chat and Cowork unified** is turned on.